# Worked example: listing skills from an MCP server

A Model Context Protocol (MCP) client wants to know which skills a server offers through the Skills extension. It sends `skills/list`. The example uses protocol revision `2026-07-28` or later and leaves out `_meta` for brevity; every real request MUST include the required request metadata.

```json
{"jsonrpc": "2.0", "id": 1, "method": "skills/list", "params": {}}
```

The server answers with a `skills` array:

```json
{
  "jsonrpc": "2.0",
  "id": 1,
  "result": {
    "resultType": "complete",
    "skills": [
      {
        "uri": "skill://code-review/SKILL.md",
        "frontmatter": {
          "name": "code-review",
          "description": "Review code using the team's checklist."
        },
        "resources": [
          {
            "uri": "skill://code-review/SKILL.md",
            "digest": "sha256:d2489d6c182e8df9c178563ff9f2eac7998a0c1bb1278c52a7fd5306e4259160",
            "size": 149
          },
          {
            "uri": "skill://code-review/references/checklist.md",
            "digest": "sha256:dbab2de7bf7db9cc95cb6ce681c3690b26184db39f75b958a0287ca6d9e24e20",
            "size": 65
          }
        ]
      }
    ],
    "ttlMs": 300000,
    "cacheScope": "public"
  }
}
```

The one entry has three fields. `uri` points to the skill's `SKILL.md` resource. `frontmatter` reproduces all YAML frontmatter fields unchanged, `name` and `description` among them. `resources` holds the complete file manifest, here two files; for generated content it would be the string `"dynamic"`. The entry is complete as it stands, so the client has no need to follow up with `skills/get` for more metadata.

Around the array sit `resultType: "complete"`, `ttlMs` and `cacheScope`. Results of both `skills/list` and `skills/get` MUST include all three. The two cache fields describe freshness and sharing, and they give no guarantee of content integrity.

`skills/list` supports pagination as well as caching. This response has no `nextCursor`. When a response does include one, the client sends another `skills/list` request with that value in `params.cursor` to get the next page.